The communications lead at a regional food bank handles many kinds of video chores in one week: an outro for a fundraiser, captions for an interview, a vertical cut for phones. Before adding anything to Claude, he wants to know which of those jobs a single plugin covers.

The Claude marketplace listing for Picsart Media Studio names six uses, each paired with an example prompt:

1. Start from a Template
2. Use Your Own Media
3. Edit and Assemble Videos
4. Add Captions
5. Reframe Videos
6. Preview and Export

His outro falls under templates, the interview under captions, and the vertical cut under reframing. In each case he makes a plain-language request, and the listing says every result is an editable scene he can refine and render again.